`design-lifecycle-email` is one of the skills in the Claude marketplace plugin Email Design & Copy - Automations.app. It both designs and writes, delivering finished responsive HTML for six kinds of email: welcome, onboarding, trial activation, abandoned cart, post-purchase and win-back. The skill is intended for messages that depend on a lifecycle stage or a customer event.